**`/claude-security scan my branch` and `/claude-security scan commit`**

These two requests make the Claude Security plugin for Claude Code scan one of your open pull requests or a single commit. Both need Git, and both need the target checked out from your shell before you ask at the Claude Code prompt.

For a pull request whose branch is `feature-auth`:

```bash
git checkout feature-auth
```

```text
/claude-security scan my branch
```

For the commit `abc1234`:

```bash
git checkout abc1234
```

```text
/claude-security scan commit abc1234
```